**One Holiday With Seasonal Planner for Etsy, in Time Order**

Seasonal Planner for Etsy is a plugin in the Claude marketplace for Etsy sellers. This timeline places four of its skills at the points in a holiday season where a seller might use them, with Christmas as the example.

**Before any work begins.** The seller asks what season to prepare for. The seasonal-calendar skill lays out the holidays and seasons to get ready for now and the ones that follow. It gives a date to start, the date of the holiday and a clean-up week.

**At the start of preparation.** The seller asks for Christmas keywords. The season-keywords skill looks for Etsy keywords for the holiday that fit the seller's product. Estimated searches appear only under one condition, which is that the user is signed in. The same skill serves Valentine's Day, Mother's Day, Halloween and other seasons.

**Ahead of the holiday.** The seller asks which listings fit Christmas. That request belongs to season-tag-plan, which plans seasonal tags for Etsy listings and applies them. A plan covers one holiday and includes the tags before and after. Valentine's Day, Mother's Day, Father's Day and Easter are among the other holidays it handles.

**Once the holiday is over.** The seller asks to have the Christmas tags removed. The after-season-cleanup skill finds the Etsy listings that still carry holiday tags and swaps those tags back. It is also the skill for taking off Valentine or other seasonal tags when their holiday has passed.